Tool inheritance for Claude Code subagents starts from the built-in tools and MCP tools available in the main conversation, then narrows that pool with two filters. The first filter removes a short list of tools from every subagent. The second reduces the built-in tool set for subagents that run in the background, which is the default way they run. Forks are the exception: they skip both filters and receive their parent conversation's exact tool pool.